**Events as the interface to a Claude Managed Agents session**

In Claude Managed Agents (beta), a client talks to a running agent through events that travel in both directions. The unit of work is a session. The Python SDK creates one with `client.beta.sessions.create()`, which takes two arguments here: `agent`, a reference to an already defined agent by ID and version, and `environment_id`, the ID of an existing environment.

```python
session = client.beta.sessions.create(
    agent={"type": "agent", "id": agent.id, "version": agent.version},
    environment_id=environment.id,
)

task = "List the five largest files and report their sizes."

with client.beta.sessions.events.stream(session.id) as stream:
    client.beta.sessions.events.send(
        session.id,
        events=[{"type": "user.message", "content": [{"type": "text", "text": task}]}],
    )
    for event in stream:
        if event.type == "session.status_idle":
            break
```

Three event types explain the exchange. The client sends `user.message` to hand over a task, and it does so inside the `with` block that keeps `client.beta.sessions.events.stream(session.id)` open.

The second, `agent.custom_tool_use`, arrives on the stream when the agent calls a custom tool, meaning a tool that the developer declared with JSON Schema. Custom tools are the only ones that the client executes. This event replaces the Messages API routine of iterating `tool_use` blocks and answering with `tool_result` messages. The program above has no branch for it, which suits an agent that has only built-in tools.

The third, `session.status_idle`, says that the agent has nothing more to do. The client leaves its `for` loop at that point. A Messages API loop makes the same decision by testing `response.stop_reason == "end_turn"`.